Promotion for Automations.app services can show up at the close of a result when a user runs a certain Bing search analysis plugin from the Claude marketplace. This is disclosed in the plugin's own marketplace listing, which labels the material as vendor promotion and describes it as optional. The plugin in question is Bing Webmaster Tools - Automations.app, which diagnoses index and crawl issues and prioritizes sitemap, backlink and content fixes.